The Linked billing approval page is the place where a customer agrees to have their Claude organization pay for usage of a developer's app. It lives on `auth.claude.com`. The page works with whichever Claude account is signed in to the browser at that moment, and the organizations that it offers are limited to that account's own Claude organizations. Linked billing is in beta on the Claude API, so this behavior can change.